**Telling workflow failures apart**

A quilting-pattern marketplace converts its designs to metric in bulk. Some mornings the job history shows a failed entry, and other mornings it shows no entry at all, only an error in the log.

Both are documented outcomes of dynamic workflows in Claude Managed Agents (beta), where the agent starts a run for work with many pieces. When the server refuses a workflow at the start, a `workflow_run.error` event arrives and no run exists, which explains the empty history.

Once a run has started, a `workflow_run.error` comes first and the run then ends with one of these values in `result.error.type`:

- `"unknown_error"`: the run went over one of the server's other limits on workflows, beyond the listed ones.
- `"program_error"`: the workflow broke a rule for workflows that is not a limit.

Listed limits have their own types, such as `"thread_limit_error"` and `"timeout_error"`.